**New to OpenTelemetry: what are "traces" and "spans" in the context of Claude?**

*I keep seeing both words. Also, is this some Anthropic-specific format?*

It isn't specific to Anthropic. OpenTelemetry (OTel) is a vendor-neutral standard, and most observability platforms support it. The Claude API and the Anthropic SDK use it for tracing.

The two terms describe a whole and its parts. A *trace* is the complete record of one request passing through your system. A *span* is a single step inside that trace. With Claude, a model request is one example of a span, and a tool use is another. So when you open a trace in your observability platform, you are looking at one request, and the spans within it are the steps that were taken.